`promiseWithResolvers` and `Simplify` are two shared definitions named in the repository-specific rules of REVIEW.md in anthropic-sdk-typescript. `promiseWithResolvers` comes from `src/internal/utils/promise.ts`, and the `Simplify` type comes from `src/lib/internal/types.ts`. A reviewer who finds a local copy of either one reports it as Important, the category that the file uses alongside functional bugs.